"Stop opening with 'I hope this finds you well,'" a museum curator types into the chat in Outlook, for the third time this week. She wants the request to stick without rewriting her settings by hand.

When a user says in chat how drafts should sound, Claude for Outlook can propose a change to one line of the Writing style field, or to one sentence of a long line. A card shows the new text and the text that it replaces, and the change is saved only if she allows it. Text she allows there goes with every later Outlook chat request.

Neither proposing nor saving a change starts a read of her sent mail. If no card ever appears, she can check "Let Claude suggest improvements" under Instructions in Settings, because Claude does not propose changes when the user has turned it off.